**The skipped custom agent error in Claude Code 2.1.359**

The error for a custom agent whose file was skipped became more informative in Claude Code 2.1.359, released January 5, 2027. It names the file that Claude Code skipped and gives the reason for skipping it. Running `claude --version` shows which version of Claude Code is installed on your machine.